**Containing a prompt-injected agent on Kubernetes**

An agent executes whatever code its model chooses, so a prompt injection could steer it toward contacting outside hosts. The Claude Agent SDK hosting cookbook in anthropics/claude-cookbooks addresses this risk at the network layer in its Kubernetes tier, known as Tier 3, where every session has its own pod. Even after an injection, arbitrary hosts stay out of the pod's reach. This protection depends on a cluster network plugin (CNI) that actually enforces network policies. The two components that deliver it are a NetworkPolicy and an egress proxy.